**`name` versus `id` on a Claude Enterprise plugin**

`name` is a weak identifier in the Claude Enterprise Plugins API. It is unique only within the plugin's marketplace, not across the organization. It is fixed for an organization-owned plugin, but it changes if a member renames their own plugin in claude.ai. The plugin's `id`, prefixed `plugin_`, is what requests take as `plugin_id`. A `plugin_id` lacking that prefix returns `400`, and one that has the prefix but is not in the organization's inventory returns `404`.